**Which backend getters changed return type in Anthropic Java SDK v3?**

*I touch the Anthropic, Bedrock, and Foundry backends directly.*

All three have getters that returned a nullable value in v2 and return an `Optional` in v3:

- `AnthropicBackend`: `apiKey()` and `authToken()`, both `Optional<String>`
- `BedrockBackend`: `apiKey()` and `awsCredentialsProvider()`
- `FoundryBackend`: `resource()`, which is the new name for `getResource()`

Replace null comparisons with a presence check:

```java
Optional<String> apiKey = backend.apiKey();
if (apiKey.isPresent()) {}
```

Calls to `apiKey()` on `AwsBackend` and `BedrockMantleBackend` need no change of this kind, because those two already returned an `Optional<String>`.